**Same 1M window, fewer words?**

*A colleague says a million tokens on recent Claude models holds less text than it used to. A million is a million, surely?*

Your colleague is right, because the tokenizer, which splits text into tokens, changed. On the current tokenizer, introduced with Claude Opus 4.7, 1M tokens comes to roughly 555k words or 2.5M Unicode characters. Models before Claude Opus 4.7 fit about 750k words into 1M tokens.

When you size input for the 1M-token context window of Claude Sonnet 5.6, plan around 555k words instead of the older 750k figure. You may also meet the rule of thumb that 200k tokens is roughly 150k words. All of these numbers are approximations.